**Scores that nobody will act on**

A deploy decision about a Claude app rests on an eval only when the person deciding believes its results. Polish does not create that belief. A builder can generate realistic test prompts and draft a reasonable rubric (the criteria used for grading), yet if neither was put in front of the user, the resulting score carries no weight with them. Confidence comes from the user reviewing and accepting the examples, then reviewing and accepting how outputs are graded. Those two acceptances are known as the sign-offs.